A developer running a self-hosted Claude Managed Agents (beta) worker in TypeScript leaves the MCP client's timeout unset, and a wrapped MCP server hangs during a call. Roughly one minute later, an error tool result comes back. That figure is approximate, and it does not come from the 325-second tool call limit that Python and Go workers fall back on. The TypeScript SDK's backstop is the default request timeout of the MCP SDK.